The `ant` CLI subcommand `messages count-tokens` reports how many Claude tokens a message contains, and the message can point to a file. In the command below, `--model` names the Claude model, which should be the one used for inference. The `--message` value describes a user message whose content is `@./CLAUDE.md`, a reference to that file. The command ends with `--transform input_tokens -r`, naming the `input_tokens` field that holds the count.

```sh
ant messages count-tokens --model claude-opus-5-6 \
  --message '{role: user, content: "@./CLAUDE.md"}' \
  --transform input_tokens -r
```